The inner loop of Anthropic's 4D Framework for AI Fluency pairs two competencies, Description and Discernment. Running it means describing what you want, evaluating what comes back, and refining. It is one of the framework's Two Nested Loops and takes place inside the work itself, while the outer loop of Delegation and Diligence runs around that work.